Pursuit is a plugin listed in the Claude marketplace on claude.com, where it appears under the tagline "Find & Win Public Sector Opportunities Early". Its intended users are sellers and go-to-market (GTM) teams whose customers are in the public sector. The listing describes a service that looks for signs of government buying intent before a formal solicitation exists and passes those signals on to sales teams.